**`thread_not_found`: compaction and server tools**

The 404 error `thread_not_found` is expected for two kinds of late result on a message thread in the Claude Messages API. A late result is an async tool result sent for an earlier call. One kind is a late result on a thread that starts at a `compaction` block. The other is a late result that follows a response that ended the turn, on a thread whose `tools` has a server tool.